Two languages are on the shortlist at a moving company that is building an agent to quote jobs from its truck-scheduling server: Python and Go. The server locks up now and then, so the lead developer asks which language would give up on a frozen request first.

Neither would. On Claude Managed Agents (beta), a self-hosted worker that wraps an MCP server depends on a backstop whenever its MCP client has no timeout, and the Python and Go SDKs use the same one. It is the worker's tool call limit, which fires after 325 seconds and turns the hung call into an error tool result. Only TypeScript differs, relying on the MCP SDK's default request timeout of about a minute. Whichever of the two languages the team picks, setting a timeout on the MCP client is what shortens the wait.